# Plugin name conflicts in Claude Code: the order of precedence

Plugins reach Claude Code from several origins, and two enabled ones can declare the same name. The comparison uses the `name` in each plugin's manifest, not the label it was installed under. A `--plugin-dir` plugin named `hello-plugin` therefore replaces `hello@example-marketplace` if that plugin's manifest also says `"name": "hello-plugin"`.

In a terminal session, the winner among enabled plugins from different origins follows this ranking, highest first:

1. A plugin whose id appears under `enabledPlugins` in managed settings.
2. An enabled plugin supplied by `--plugin-dir`, `--plugin-url`, or `CLAUDE_CODE_PLUGIN_DIRS`.
3. A plugin installed from a marketplace.
4. A skills-directory plugin, one that lives under `~/.claude/skills/` or `.claude/skills/`.
5. A plugin synced from claude.ai.

The top rank depends on the id being listed, whether its value is `true` or `false`. In both cases a `--plugin-dir` copy whose manifest name matches the name part of the id stays unloaded, and Claude Code shows:

```text
--plugin-dir copy of "<name>" ignored: plugin is locked by managed settings
```

At the bottom, a synced plugin yields to an enabled plugin of the same name from any other origin. Claude Code loads the other plugin and reports the synced copy as not loaded. Disabling your own copy lets the claude.ai one load.

The Desktop app has a rule of its own: a plugin that your organization requires loads ahead of a same-named `--plugin-dir` or skills-directory plugin.